**Q: I always thought chaining prompts was just a way to keep my code tidy. Does it fix anything in what Claude returns?**

It does, and the target is consistency. Prompt chaining means breaking a complex task into smaller, consistent subtasks and giving each one its own prompt. The problem it addresses is inconsistency errors across scaled workflows with Claude.

The reduction comes from scope: every prompt in the chain covers just one subtask. Suppose a workflow turns meeting transcripts into action lists. One prompt could pull out the decisions, and another could turn those decisions into tasks. Neither prompt carries both jobs.

Expect fewer inconsistency errors, not a promise of zero. Chaining is one of several prompting techniques for making Claude's responses more consistent.